**`@Claude !fast` in Claude Tag**

`@Claude !fast` is the Slack message that turns on fast mode (faster output at a higher cost per token) for one Claude Tag thread:

```
@Claude !fast
```

It works once an Owner has allowed fast mode for the organization, and any member who can message Claude in the channel can send it. The command is needed because allowing fast mode changes nothing automatically. Each session begins at standard speed, and there is no per-channel setting that starts sessions in fast mode.